When an assistant saves a report, a team lead would like a record that the save took place, and she also wants a short answer she can read quickly. The Chief of Staff Agent, an example in Anthropic's claude-cookbooks repository, shows both at the end of its expected communication flow.

The sequence diagram in `claude_agent_sdk/chief_of_staff_agent/flow_diagram.md` picks up after the Task tool has delivered the results from the Financial Analyst subagent, the secondary agent that carried out the delegated analysis. The Chief of Staff writes the report to disk. It then triggers a post-write hook, a step that runs after the write, and the hook logs to an audit trail. As the last message in the flow, the Chief of Staff returns an executive summary to the user. In this expected order, the saved report and the audit trail entry both come before the summary.